New hires at a logistics startup keep asking the lead engineer where certain functions live in the codebase. He wants a search tool that finds relevant source files from a question, and some of those files are long.

Voyage AI's `voyage-code-2` is the embedding model aimed at this job. The Claude Cookbooks embeddings guide describes it as optimized for code retrieval, claims it is 17% better than alternatives, and adds that it is also state of the art on general-purpose corpora. Its context length is 16000, which is 4x the 4000 of the generalist `voyage-2`, allowing more flexible usage, and its vectors have 1536 dimensions. The guide notes a trade-off: `voyage-code-2` runs at a slightly higher latency. He selects it by passing its name as the `model` argument:

```python
result = vo.embed(texts, model="voyage-code-2", input_type="document")
```

Here `vo` is `voyageai.Client()` and `texts` is a list of strings.